**My report groups by two chat tags, two project tags and `model`. Am I burning through the five-dimension cap, and how long a range can I ask for?**

You've used one dimension and four tags. In the Claude usage and cost analytics API (beta, header `analytics-usage-cost-2026-08-24`), project tags and chat and session tags (`tags.claude_apps[<key>]`) share a limit of five tags, and neither kind counts toward the five dimensions in `group_by`.

Your longest range is 3 days, and dropping `model` wouldn't extend it. Whenever `tags.claude_apps[<key>]` is grouped with any other tag, project tags included, the limits for grouping with another dimension apply. Those limits also mean that `time_bucket_width` must be `1d` or unset, since `1h` and `1m` aren't supported. Exceeding a limit returns a `400` error.